**My Agent Skill already has a reference file per business domain. Sometimes the task is just finding one metric in them, though. Can I give Claude a shortcut for that?**

Yes. Add a "Quick search" section to `SKILL.md`, the Skill's main instruction file, listing grep commands that locate specific metrics in the reference files. For a BigQuery analysis Skill whose `reference/` directory contains files such as `finance.md`, `sales.md`, and `product.md`, the section can look like this:

````markdown
## Quick search

Find specific metrics using grep:

```bash
grep -i "revenue" reference/finance.md
grep -i "pipeline" reference/sales.md
grep -i "api usage" reference/product.md
```
````

Each command pairs a search term with the domain file that covers it: revenue with finance, pipeline with sales, and API usage with product.